The wait tool is part of async tools on the Claude Messages API, the feature that lets a slow tool call stay open while the conversation continues. The application declares the wait tool in `tools` and answers its calls. A supported model such as Claude Opus 5.5 calls it when there is nothing else to do or say until a result arrives. Claude may end its turn instead, for example to answer the user. In both cases, the slow tool's call keeps running until a later message brings its outcome.